**I've heard the titles header can bounce on Bedrock. I'm picking an Opus, Sonnet or Haiku model for a progress indicator, so which ones avoid that warning?**

On Amazon Bedrock's `bedrock-runtime` endpoint, nine models from those families have beta support for thinking titles with no header-rejection caveat:

- **Opus:** Claude Opus 5.6, 5.5, 5, 4.8 and 4.7
- **Sonnet:** Claude Sonnet 5.6, 5.5 and 5
- **Haiku:** Claude Haiku 5.5

The warning you heard covers Claude 4.6 and earlier models on that endpoint, which might answer the `thinking-display-titles-2026-12-01` header with a 400 error. Thinking titles are short streamed lines about what Claude is working on, available through the Messages API. A thinking block can have several titles or none, so show your own indicator until one arrives.